**The vendor offers a full-access key and a restricted one. Which belongs in our Claude Tag Bundle?**

Use the restricted key, scoped to only the access that Claude needs. A Claude Tag Bundle holds credentials that let Claude work with outside services from Slack, and anyone who can work with Claude where the Bundle is attached can have Claude use them. If the Bundle is attached to a busy support channel, everyone who can work with Claude there can ask for something that the key permits. With the full-access key, that reach covers whatever the key can do on the hosts and paths that the credential covers.

Choose the key before you add it through the Claude Tag API, which is in beta and available to Claude Enterprise organizations only.